**Q: Deleted my Claude recaps. Will they still show up in an export?**

No. Monthly recaps that you deleted aren't included in your Claude data export. Deleting means opening your recap on the Reflect page, selecting "Delete stored reflections" at the end of the page, and confirming with "Delete." That removes the stored recaps for the account you're using, across all periods and devices, and it can't be undone. In some cases a recap can stay stored for longer. Keep in mind that with memory on, Claude may generate a new recap the next time you open the page, and saved recaps are exported. Turning memory off is different from deleting: it only hides recaps, and those still appear in the export.